**Q: When a model answers a multi-step question right away and sounds sure of itself, I assume it's correct. Why would I want Claude to spend time thinking first?**

Confidence is a poor signal here. A model that is asked a multi-step question and answers immediately can get it wrong while sounding completely certain. Claude's extended thinking feature targets exactly that failure mode. It gives Claude room to work through the problem step by step, generating reasoning tokens (a chain of thought) before it writes the final response. The benefit shows up on hard problems such as math, multi-step logic and code debugging. For simple classification or extraction, the extra reasoning adds latency and cost without improving results.